**Q: `<chart-digest>`, `<gateway-digest>`, `<client-digest>`: where do these come from for a Claude Enterprise MCP tunnel?**

They come from the MCP tunnel releases page, along with the chart version. The three digests identify the Helm chart, the `tunnel-gateway` (proxy) image and the `tunnel-client` image, and each one starts with `sha256:`.

Don't read them from the registry. Older releases were signed too, so an old digest picked up there passes cosign's signature check just like a current one, and a successful check wouldn't show you the difference.

Once you have the version and the three digests, put them in place of the placeholders in the cosign verification command, then reuse those same values in the later deployment steps.